**Worked example: a sales CRM wired to Zoom Phone**

Suppose a developer maintains a customer relationship management (CRM) application for a sales team and wants representatives to call and text leads from it. The Zoom Phone skill in the partner-built Zoom plugin for Claude, published in Anthropic's knowledge-work-plugins GitHub repository, describes four scenarios that can be combined for this job.

*The phone itself.* The developer starts with the Smart Embed CRM softphone scenario. Zoom Phone Smart Embed goes in the CRM sidebar, so a representative can both dial out and answer there. Call outcomes are then logged back into CRM records.

*Dialing from a list.* The team works from a table of leads, so the developer adds click-to-call. Each contact row launches a call in one of two ways: with `zp-make-call`, or with a URI scheme launch, meaning a specially prefixed link. The application also subscribes to call status events, which drive the UI updates.

*Recording what happened.* A disposition is a label for how a call turned out, and this team has its own labels. The call disposition and notes pipeline uses `zp-save-log-event` and `zp-notes-save-event` to capture custom dispositions and sync them to third-party systems.

*Following up by text.* Finally, the developer applies the SMS follow-up automation scenario, which pairs `zoomphonesms://` with Smart Embed SMS events. These trigger follow-up tasks and SLA (service-level agreement) timers.

The finished design uses four named identifiers: `zp-make-call` for dialing, `zp-save-log-event` and `zp-notes-save-event` for dispositions and notes, and `zoomphonesms://` for text messages.